Nadia runs the office for a small architecture studio, and most of her week goes to questions that the handbook already answers: how long parental leave lasts, who approves a trip, what the dental plan includes. She wants colleagues to get those answers without decoding handbook language.

The policy-lookup skill addresses this. It belongs to the human-resources plugin in Anthropic's GitHub repository anthropics/knowledge-work-plugins, and its job is to find company policies and explain them in plain language. It answers employee questions about policies, benefits and procedures in one of two ways: by searching knowledge bases that have been connected, or by using handbook content the user provides. Nadia can install the plugin with these commands:

```bash
claude plugin marketplace add anthropics/knowledge-work-plugins
claude plugin install human-resources@knowledge-work-plugins
```

After that, she can supply the studio's handbook and put a question to it.